**`/v1/models` and model objects in Anthropic C# SDK 12.54.0**

`/v1/models` is the Claude API path for models, and version 12.54.0 (2026-10-07) of the Anthropic C# SDK extended what it covers. The release added lifecycle stage fields and a lifecycle stage filter to `/v1/models`. It also added `line` to model objects, and it added web search support and code execution support to model capabilities.